**`usage.cache_read_input_tokens` and `usage.cache_creation_input_tokens`**

These two fields on a Claude API response report tokens read from the prompt cache and tokens written to it. Logging both for each response and watching their ratio tracks the cache hit rate. In Anthropic's Python SDK, with `r` as the result of `client.messages.create(...)`:

```python
print(r.usage.cache_read_input_tokens, r.usage.cache_creation_input_tokens)
```

The Claude Console shows the cache read/write token split as well. Monitor the hit rate both during and after cost optimization to catch changes that break the cache.